**Claude keeps picking up the people chatting next to me when I use voice on the train platform. Any fix?**

Switch to push-to-talk mode. Claude's voice mode, a beta feature on all plans, defaults to hands-free mode, which listens continuously and works best in quiet places. In push-to-talk mode you hold a button while you speak and release it when you finish.

That gives you more control over when Claude listens, so it is more reliable on busy streets, in crowded rooms, or with other people talking nearby. Use it whenever your surroundings are noisy or Claude struggles to tell your voice apart from background sounds.